Narrowing descriptions and merging overlapping Skills are the two fixes for one kind of trouble in a Claude deployment. The trouble starts when a freshly added Skill describes itself too broadly and begins activating on requests that belonged to Skills already deployed. Those older Skills are degraded by the addition. Enterprise evaluation of Agent Skills records this as a failure of coexistence.